Reasoning produced by Claude Fable 5.2 or Claude Mythos 5.2 is dropped by the Claude API for turns that run on any other model, with Claude Opus 5.6 as the sole exception. The rule reaches beyond switches that you make deliberately. A retry on one of Claude Fable 5.2's permitted fallback targets is also a turn on another model, so the API drops the reasoning for it under the same rule.